**Q: I assume the K-12 lesson plan skill has Claude ask me which design system I want before it lays out handouts on the canvas. True?**

That assumption is mistaken. In the `k12-lesson-plan-creation` skill from anthropics/k12-teacher-skills, `rendering/claude-artifact.md` names two cases in which Claude uses a design system for the lesson's Design canvas: one is marked as the default, or the teacher names one. Outside those cases the instruction is, "Otherwise don't ask about one." A teacher who wants a particular design system applied to the lesson's pages can therefore name it, and Claude is told to use it. A teacher who names none, with no default marked, isn't supposed to be asked about it.